Two tools on Hiroshi's MCP server were written years apart. The older one names an earlier JSON Schema dialect in its `$schema` field, and the newer one has no `$schema` at all. Both contain a similar construct, yet Claude Code excludes only the newer tool.

The difference comes from which schemas get the meta-schema check. Claude Code validates an MCP tool's input schema against the JSON Schema draft 2020-12 meta-schema when the schema declares draft 2020-12 or declares no `$schema`. A schema that declares any other dialect skips this check, which explains why the older tool got through.

Declaring another dialect doesn't exempt a tool from everything. The property-name check still runs, so the older tool's top-level property names must be 1 to 64 characters using only ASCII letters, digits, `_`, `.`, and `-`.